**Q: I maintain the MCP server, and ops plans to run our Claude Enterprise MCP tunnel from two clusters. Does that put any requirement on my code?**

It does, and it concerns sessions. With two installs of the tunnel stack, each request can arrive at either install, since any connected tunnel client can receive it. A session might begin through the install in the first cluster, and a later request for that session might come in through the install in the second.

Your MCP server has to accept that later request even though the session started through another install. This applies to each MCP server behind the tunnel, so check all of them before the second install goes live. On the ops side, both installs need identical routes.